# Code review: a Create Workspace request body

A teammate submitted this JSON for the Claude API's `POST /v1/organizations/workspaces` endpoint:

```json
{
  "name": "",
  "display_color": "#6CB",
  "tags": {"anthropic_team": "search", "priority": 1},
  "data_residency": {"allowed_inference_geos": ["us"]}
}
```

**`name`:** An empty string is too short. This is the one required parameter, and its length must be from 1 to 255 characters. Everything else in the body is optional.

**`display_color`:** The field sets the color that represents the Workspace in the Anthropic Console, and it must match `^#[0-9A-Fa-f]{6}$`, with a maximum of 7 characters. Three-digit shorthand fails the pattern, so write `#` followed by six hex digits.

**`tags`:** There are two problems here. Tag keys may not begin with `anthropic`, which rules out `anthropic_team`. Tags are also string key-value pairs, so the number `1` needs to become a string.

**`data_residency`:** The array form of `allowed_inference_geos` is valid, since it may list `"global"` and `"us"` as an alternative to the default string `"unrestricted"`. The trouble is the missing `default_inference_geo`, the geo applied to requests that omit the parameter. Its default is `"global"`, and it must belong to the allowed list unless that list is `"unrestricted"`. With only `"us"` allowed, set the default to `"us"` explicitly.

The revised body:

```json
{
  "name": "Search team",
  "display_color": "#6C5BB9",
  "tags": {"team": "search", "priority": "1"},
  "data_residency": {
    "allowed_inference_geos": ["us"],
    "default_inference_geo": "us"
  }
}
```